**How to write a manual agentic loop on the Claude Messages API in Python**

A manual agentic loop replaces the SDK tool runner (the beta helper that automates tool execution) with your own code. It suits cases such as a custom transport, requests the SDK can't construct, per-token streaming where an SDK's runner offers none, unrelated work interleaved between turns, or a project that avoids beta dependencies.

1. Send the request and read `stop_reason`.
2. Continue on `tool_use` or `pause_turn`. If you set `pause_after_compaction`, continue on `compaction` too.
3. For each continuing turn, append the whole `response.content` as the assistant message, which keeps its `tool_use` blocks in the history.
4. Execute tools only when the stop reason is `tool_use`.
5. Give every `tool_result` the `tool_use_id` of the call it answers.

```python
for _ in range(20):  # cap the turns, including resumes
    response = client.messages.create(
        model="claude-opus-5-6", max_tokens=16000, messages=messages, tools=tools
    )
    if response.stop_reason not in ("tool_use", "pause_turn"):
        break
    messages.append({"role": "assistant", "content": response.content})
    if response.stop_reason == "tool_use":
        messages.append({"role": "user", "content": run_tools(response.content)})
```

Here `run_tools` is your function. It returns one `tool_result` per call, each with the matching `tool_use_id`. The code omits `compaction` because it doesn't set `pause_after_compaction`. On `pause_turn`, which comes from server-side tools reaching an iteration limit, the loop resends without adding a user message.

The exit condition above has to change for async tools, meaning slow calls first answered with `status: "running"`. With one of those in flight, `end_turn` is not the end: the loop stays alive until it can send the result.